**What do the two timestamps on a group member mean?**

*Question:* When I list a compliance group's members with the Claude API, each one has `created_at` and `updated_at`. I take it `created_at` is when the person's account was made? And can I count on both being filled in?

*Answer:* No on both counts. On the List Compliance Group Members endpoint (`GET /v1/compliance/groups/{group_id}/members`), the timestamps describe the membership. `created_at` is the membership creation timestamp, and `updated_at` is the time the membership was last updated. Each is a date-time string in RFC 3339 format, a standard timestamp notation that looks like `2025-03-12T18:22:41.123456Z` or `2025-03-14T09:05:17.456789Z`. Either field can be null, so check for null before handing the value to a date parser.